In her shell profile, a solo developer of a meditation-script app keeps an alias that prints the Claude models with a beta switched on. She has just moved the `ant` command-line tool to version 2.0.0, the first release to use Claude API version `2026-10-21`, and the alias needs attention.

The `ant models` commands no longer take `--beta`. Commands that send a beta header now live under `ant beta:models`, and the flag itself is written as before:

```bash
# Before
ant models list --beta "$BETA"

# After
ant beta:models list --beta "$BETA"
```

Only the command group changes, from `models` to `beta:models`. The SDKs follow the same pattern: their non-beta Models methods drop `betas`, and the beta namespace, such as `client.beta.models`, is where beta headers are passed.